`325 seconds` is the value of the worker's tool call limit in both the Python SDK and the Go SDK for self-hosted workers in Claude Managed Agents (beta, header `managed-agents-2026-04-01`). This limit comes into play when the worker's MCP client has no timeout and a call to a wrapped MCP server hangs. Neither SDK produces an error tool result for that call earlier. Both keep waiting until the tool call limit fires, and only at that point does the hung call become an error tool result.